A platform engineer named Tomasz is writing the error table for an internal upload tool. He has one row that treats every HTTP 400 as a wrong character set, and he wants to know whether that row is too broad.

It is. His tool calls Create Plugin, `POST /v1/organizations/plugins`, the Plugins API endpoint that creates an organization-owned Plugin and its first version from uploaded files. Besides `unsupported_charset`, this endpoint can return two more specific codes with HTTP status 400: `cmek_key_disabled` and `cmek_key_network_blocked`. Since all three share a status, Tomasz should read `error.details.error_code` in the response body and give each code its own row.

His table applies to Claude Enterprise organizations, the only ones with access to the Plugins API. Claude Platform (Claude Console) organizations and organizations with HIPAA readiness enabled cannot use it.